**I always thought compaction kicks in whenever the token threshold is crossed, period. Can a bad tool call really get in its way?**

Yes, within one request. With strict tool use on the Claude API (`strict: true`), a call can fail to match its schema or name a client tool that the request doesn't include. After such a call, two context management features might not run again until your next request: compaction at a token threshold, and tool result clearing.

So the pause is tied to the request in which the mismatch happened, and it is a possibility, not a certainty. You may get no direct signal, because on models later than Claude 5.5 a mismatch can show up only as fewer tool calls with no error. In rare cases the response stops with `schema_enforcement_failed` and should be discarded.